A museum's software contractor wants a recorded narration to play into a remote tour session as if someone were speaking, without a physical microphone.

The Zoom Video SDK for Windows has a virtual microphone interface for this, `IZoomVideoSDKVirtualAudioMic`, paired with a sender:

```cpp
class IZoomVideoSDKVirtualAudioMic {
public:
    virtual void onMicInitialize(IZoomVideoSDKAudioSender* sender) = 0;
    virtual void onMicStartSend() = 0;
    virtual void onMicStopSend() = 0;
    virtual void onMicUninitialized() = 0;
};

class IZoomVideoSDKAudioSender {
public:
    virtual ZoomVideoSDKErrors Send(char* data,
                                   unsigned int dataLength,
                                   int sampleRate) = 0;
};
```

`onMicInitialize` is the only callback that passes the sender pointer, so the contractor gets it there. The narration goes out through `Send`, which takes the data, its length and the sample rate. `Send` returns a `ZoomVideoSDKErrors` value, the SDK's error enum, which she can check after each call. The partner-built Zoom plugin's Windows reference documents both classes.